Restaurant chains pay for a menu-planning service built on Claude Platform. The founder wants to add a "nothing is retained" option to the pricing page and switch it on for any chain that ticks the box.

That option is zero data retention (ZDR), and a ticked box isn't enough on the models that Anthropic's eligibility check covers. The chains are the service's "end customers", meaning the platform's own customers, and the service has to check which of them are eligible before offering ZDR. Eligibility has two conditions, and both must hold: the chain has a direct agreement with the menu-planning company, and it meets Anthropic's eligibility criteria. The check applies only to certain models. On those models, a chain that fails either condition gets standard data retention.